**How do I archive one of my Claude Managed Agents agents if it lives on Amazon Bedrock?**

Send a POST request to the Archive Agent endpoint for Amazon Bedrock: `POST /anthropic/v1/agents/{agent_id}/archive`. Its job is to archive an agent, and the agent's unique identifier goes where `{agent_id}` appears in the path. The Bedrock route begins with `/anthropic/v1/`, and the action is expressed by the `/archive` suffix together with the POST method. This endpoint belongs to the beta part of the Claude API, and Anthropic's sample call carries the header `anthropic-beta: managed-agents-2026-04-01`. When the call succeeds, the response is the agent itself, as a `BetaManagedAgentsBedrockAgent` object.